**My research agent on Claude Sonnet 4.5 has a thinking budget. I'd like it to reflect after each search result comes back, before the next call. How?**

What you're describing is called interleaving, which is thinking between tool calls. Under extended thinking (thinking type `"enabled"` with `budget_tokens`), it happens only when you send the `interleaved-thinking-2025-05-14` beta. With that beta, Claude Sonnet 4.5 interleaves on platforms that still serve it, and so do Claude Opus 4.5, Claude Haiku 4.5, Claude Opus 4.1, Claude Opus 4 and Claude Sonnet 4. If you later upgrade to Claude Sonnet 4.6, the beta still produces interleaving there, but that use is deprecated and adaptive thinking is the recommended replacement.